**`--exclude-dynamic-system-prompt-sections`**

`--exclude-dynamic-system-prompt-sections` is a flag that Claude Code, Anthropic's agentic coding tool for the terminal, added in version 2.1.98. The flag belongs to Claude Code's print mode. Its stated purpose in the changelog is "improved cross-user prompt caching", meaning prompt caching that works better across different users.

```
--exclude-dynamic-system-prompt-sections
```